Nothing crashes in Kwame's ticket-handling agent, built during Anthropic's Agent SDK workshop (anthropics/agent-sdk-workshop). The key loads and the agent runs, but the replies that it drafts are poor. His whole system prompt reads "Be helpful", and he keeps re-running the same ticket hoping for better.

Bad output from a working agent is a prompt engineering problem, and the workshop's general advice is to be more specific in the system prompt. "Be helpful" is too vague. An actionable prompt names the steps and their order:

```
When given a ticket, first look up the customer, then search the KB, then draft a response
```

Here KB means the knowledge base. For suggestions tailored to his exercise, Kwame can also read the "What to tinker with" notes that come with each workshop breakout.